**Capping heavy usage without policing it by hand**

A translation agency's operations lead, Amara, reviews model usage each Friday and messages whoever ran far above the rest. She would rather have Claude Desktop apply a ceiling over a set period and give a heads-up on the way there.

Claude Desktop on 3P (third-party mode) provides three token cap keys in the Limits category of its managed configuration:

- `inferenceMaxTokensPerWindow`, shown as "Max tokens per window", is the ceiling.
- `inferenceTokenWindowHours`, shown as "Token cap window", is the period.
- `inferenceTokenWarningPercent`, shown as "Token limit warning", is the warning.

All three work with the Admin Console. Unless a key's own label says otherwise, a key can also be set in an MDM (device management) profile or the local configuration file, or returned from a bootstrap server.